**Q: We're planning to move sessions onto self-hosted runners and reuse our existing Claude Tag credentials. Are there any kinds that won't carry over?**

Two kinds won't. Claude can't use Claude Tag's federated connections or **Body parameter** credentials through the self-hosted Agent Proxy. That proxy, in public beta, is the component you run in your own network so that Claude Code sessions on self-hosted runners can use Claude Tag bundles, which are named sets of access such as connectors and allowed domains. It adds a saved credential to each allowed request for a host that has one set up. Before the move, go through your bundles and note every service that depends on a federated connection or a **Body parameter** credential.